**Combining tools and request settings in Go**

With tools defined, a Go application needs to join them to a request: a model such as `claude-opus-5-6`, a `MaxTokens` value such as 16000, the messages, and an iteration setting such as 5. The request fields are nested in `anthropic.BetaMessageNewParams`, whereas `MaxIterations` belongs to the outer `anthropic.BetaToolRunnerParams`. Passing that struct and the tools to `client.Beta.Messages.NewToolRunner` yields the Anthropic Go SDK's tool runner (beta). Here `tools` is a `[]anthropic.BetaTool` and `messages` a `[]anthropic.BetaMessageParam`:

```go
params := anthropic.BetaMessageNewParams{
    Model:     "claude-opus-5-6",
    MaxTokens: 16000,
    Messages:  messages,
}
runner := client.Beta.Messages.NewToolRunner(tools, anthropic.BetaToolRunnerParams{
    BetaMessageNewParams: params,
    MaxIterations:        5,
})
```